Variance commentary from Claude Cowork can offer more interpretation and fewer line-by-line details than an audit write-up of the same numbers; that shift comes from naming the audience in the prompt, for example leadership. It can also leave out minor movements and concentrate on the significant ones, which happens when the prompt states a cutoff like "10% or $50K". That cutoff is the materiality threshold.